Busy and waiting states are reported at two levels in Claude Managed Agents (beta). When input is awaited, a `stop_reason` comes with the event, which is `session.status_idle` for the session and `session.thread_status_idle` for a thread that finished its turn. A thread that starts executing triggers `session.thread_status_running`, an event that all sessions send for their primary thread. Active processing by the agent is shown by `session.status_running`.